**Protecting the `/mcp` route of an Express server in TypeScript**

To make `/mcp` on a Model Context Protocol (MCP) server require a bearer token, register the route with `app.all` and list the token check, `requireAuth` (created by `requireBearerAuth`), before the code that handles MCP requests. That code starts from a function returning a new `McpServer`, whose tools are added with `registerTool`. The MCP TypeScript SDK wraps the function with `createMcpHandler` and then `toNodeHandler`:

```typescript
import { toNodeHandler } from "@modelcontextprotocol/node";
import { createMcpHandler, McpServer } from "@modelcontextprotocol/server";

function createServer() {
  const server = new McpServer({ name: "math", version: "1.0.0" });
  // server.registerTool(...) for each tool
  return server;
}

const handler = toNodeHandler(createMcpHandler(createServer));
app.all("/mcp", requireAuth, (req, res) => void handler(req, res, req.body));
```